**Test plan: edge cases for a Python client of the Spend Limits API**

The client under test formats values from the Claude Enterprise Spend Limits API. Money arrives as strings in the minor unit of the organization's billing currency, which means cents for USD. The helper below parses decimals and divides by 100, avoiding binary floating-point, which is the wrong tool for large values.

```python
from decimal import Decimal

def dollars(minor_units: str) -> Decimal:
    return Decimal(minor_units) / 100
```

| Case | Input | Expected result |
| --- | --- | --- |
| Whole amount | `amount` `"50000"`, `currency` `"USD"` | $500.00 |
| Fractional spend | `period_to_date_spend` `"41280.125"` | Parses without error to 412.80125 |
| Unlimited member | `amount: null` on an effective row | Label "unlimited" |
| Included usage only | `amount: "0"` on an effective row | Never labeled unlimited; the member cannot go beyond the plan's included usage |
| Configured row | `amount: null` from `GET /v1/organizations/spend_limits/{id}` | Label "no numeric limit set"; check the member's effective row to tell unlimited from included-usage-only |
| Pending request, summary present | `spend_summary` populated | Show the live effective limit and period-to-date spend |
| Pending request, summary missing | `spend_summary: null` | No crash; the summary could not be computed |
| Resolved request | Status `approved` or `denied` | `spend_summary` is `null` |

An effective row is one member's resolved limit, and a request is a member's ask for a higher one. For the two effective-row cases, exercise this Python SDK loop:

```python
client = anthropic.Anthropic()

effective_limits = client.beta.organization.spend_limits.effective.list(limit=20)

for effective_limit in effective_limits:
    scope = effective_limit.scope
    if scope.type == "user":
        amount = effective_limit.amount or "unlimited"
```

The string `"0"` is truthy in Python, so the fallback fires for the null case and leaves `"0"` intact.